**Computer use on Claude Team and Enterprise plans**

Computer use is a Claude feature that is rolling out gradually, in beta, to Team and Enterprise plans. It does not start enabled. According to Anthropic's Claude changelog, computer use stays off for an organization until someone with the Owner or Primary Owner role turns it on for that organization.